In the advisor tool (beta), the advisor's `model` has to be compatible with the executor, the model that the advisor serves. A Claude Opus 5.5 executor accepts several advisors, among them Claude Opus 5.5 and Claude Fable 5.1. A Claude Fable 5.2 executor accepts two, and any other choice returns a 400 error. When the executor changes from Claude Opus 5.5 to Claude Fable 5.2, set the advisor to `claude-fable-5-2` or `claude-mythos-5-2`.